Does Claude for Excel support zero data retention (ZDR, meaning Legacy ZDR)? No, it does not currently. This sets it apart from Claude Code, which is eligible in two ways: through a Commercial organization's Legacy ZDR arrangement when used with pay-as-you-go API keys, or through ZDR for Claude Code on Claude Enterprise when Anthropic has enabled that offering for the organization.